**Cases, notices and items compared in the beta Compliance API**

Under `/v1/compliance/review`, the Claude platform's beta Compliance API has three Review resources. Each has its own path segment and its own ID for reading a single record.

| Resource | Segment | Single-record request |
|---|---|---|
| Review case | `/cases` | `GET /v1/compliance/review/cases/{case_id}` |
| Review notice | `/notices` | `GET /v1/compliance/review/notices/{notice_id}` |
| Review item | `/items` | `GET /v1/compliance/review/items/{item_id}` |

Get Review Case and Get Review Notice are parallel in shape. The first takes a `case_id` and reads one review case. The second takes a `notice_id` and reads one review notice. In both, the ID is the final part of the path.

Notices are tied to cases through a field named `case_ids`, and that tie governs what List Review Notices shows. The endpoint, `GET /v1/compliance/review/notices`, lists the notices that Anthropic has issued to the organizations the API key can reach, starting with the newest by default. Reaching the organization is not sufficient on its own, however. A notice appears only if the key can read every case in its `case_ids`.

Consider a notice whose `case_ids` names three cases. An API key that can read all three meets the condition for that notice. A key that can read only two of the three does not, so List Review Notices leaves that notice out of its results for that key.